The maker of a wound dressing hopes to show only that its product performs no worse than the usual one. Its clinical manager wonders how that aim figures in planning enrollment.

Before sizing a trial, Step 4 of the clinical-trial-protocol skill in Anthropic's life-sciences repository determines the design from protocol Section 4 on two axes. One is randomized controlled trial (RCT) versus single-arm. The other is superiority versus non-inferiority. Superiority means showing the intervention is better than control, and non-inferiority means showing it is not worse than control.

This manager's aim is non-inferiority. Superiority is the skill's default, so he has to enter `noninferiority` when asked for his choice. For non-inferiority designs the skill tells Claude not to run its sample size calculator, because the calculator has no option for a non-inferiority margin.